The Clinical Trial Forecast style guide, in Anthropic's anthropics/life-sciences repository, has two rules on how numbers are carried through a report. The first reads: "Conditions travel with numbers, never the number alone." Numbers also carry their unit and timepoint. The second concerns provenance: a number must never be laundered through "project knowledge", and the original primary citation is carried forward with it.